**Tab rules for a custom Claude browser driver? Can I report zero active tabs, or just act on whichever one is in front?**

Neither shortcut is allowed while tabs are open. Two rules apply to a subclass of `BetaAbstractBrowserToolset20260801`, the beta browser toolset class in Anthropic's Python and TypeScript SDKs.

The first concerns the state report your driver returns from `_browser_state` (Python) or `browserState` (TypeScript): whenever at least one tab is open, exactly one of them must be active, not none and not several.

The second concerns members, the driver's browser actions. Any member that takes a `tab_id` must perform its action on the tab that the ID names.